A single prompt was enough to get a test framework running, according to Jamf software engineer Nick Benyo. He wanted a shortened run of a guided self-evaluation, so he asked for a few sampled questions per competency in place of the full set. The adjustment happened on the fly, without changing code or redeploying anything. The tool under test was the self-evaluation skill that Jamf's engineering team had built in Claude Cowork.